An office manager wants her assistant to pay for toner and coffee filters. She has scrolled through the connectors directory twice, looking for Stripe's wallet, and can't find it.

The wallet is Link, and it isn't listed in the connectors directory because it is built into Claude Duet. She connects it there:

1. Select the avatar in Claude Duet.
2. Select the option to connect payments, then choose Link.
3. Sign in to the Link account and approve access.

The Stripe connector is a different thing. It lets Claude work in a Stripe account, whereas Link pays for purchases that she approves. Link is available only in Claude Duet, a research preview for Pro and Max plans in the US, and it requires a US payment method. It isn't available in Claude, Cowork, or Claude Code for now.